The tool that looks up tile sizes for a bathroom-renovation estimator keeps returning something the agent misuses. Its developer can see that the call took place, but he needs the arguments sent and the data returned, and he needs them on every debugging run this week.

The terminal view of `ant beta:sessions connect` (`ant` CLI 1.32.0 or later) has a detail mode for Claude Managed Agents sessions. It displays tool inputs and results, token usage, and status events. Ctrl+O switches it on or off while he is connected. To have the detail visible from the first moment, he adds `--verbose`, or its short form `-v`:

```bash
ant beta:sessions connect sesn_011CZkZAtmR3yMPDzynEDxu7 --verbose
```

Ctrl+O still hides the detail when he wants only the conversation.